Volunteers at a civic-tech nonprofit want an agent that summarizes activity in their GitHub projects. One of them, seeing no password field in the agent's definition, pasted an access token into its instructions.

Claude Managed Agents keeps the token elsewhere. An MCP server is an external tool server, and access to one is divided between two objects. The agent declares the server's URL without any authentication. The session supplies credentials by attaching vaults, the objects that store them. In the Ruby SDK:

```ruby
agent = client.beta.agents.create(
  name: "GitHub Assistant",
  model: :"claude-opus-5-6",
  mcp_servers: [
    {type: "url", name: "github", url: "https://api.githubcopilot.com/mcp/"}
  ],
  tools: [{type: "mcp_toolset", mcp_server_name: "github"}]
)

session = client.beta.sessions.create(
  agent: {type: "agent", id: agent.id, version: agent.version},
  environment_id: environment.id,
  async_tools: {type: "enabled"},
  vault_ids: [vault.id]
)
```

Any vault listed in `vault_ids` has to contain credentials for the MCP server URLs that the agent declares, here `https://api.githubcopilot.com/mcp/`. The agent is created once during setup, and its stored ID is reused for later sessions.